**I log latency as `latency_ms`, and the eval viewer's perf columns show zeros. Is there a naming rule?**

Yes. The full report viewer in the `/claude-api build-eval` workflow for Claude apps reads side-channel performance keys from `results.jsonl` rows by exact name. These are the defaults that it renders as columns:

```
latency_s
tool_calls
web_searches
usage: {input_tokens, output_tokens, cache_read_input_tokens, cache_creation_input_tokens}
```

Your `latency_ms` key doesn't match `latency_s`. You can record latency under the default name, or declare your own fields through a `perf_fields` list in `.claude/hillclimb/<flow>/_state.json`. That list is the right tool whenever the runner skipped some defaults or the flow's meaningful per-case fields differ, since the table then shows what you measured instead of zeros.